Lena, a data engineer at a publisher, is writing an admin page with three buttons for a bulk job that sends many requests to Claude: start it, look at it again, and call it off. She has begun writing a separate display function for each button's response.

One function is enough. In the Anthropic TypeScript SDK's beta message batches methods, all three calls return a `BetaMessageBatch`:

```ts
client.beta.messages.batches.create({ ...params });
// POST /v1/messages/batches

client.beta.messages.batches.retrieve(messageBatchID, { ...params });
// GET /v1/messages/batches/{message_batch_id}

client.beta.messages.batches.cancel(messageBatchID, { ...params });
// POST /v1/messages/batches/{message_batch_id}/cancel
```

`create` takes only the request parameters, while `retrieve` and `cancel` take the batch's ID first. Cancelling is a POST to the `/cancel` path rather than a DELETE. These methods belong to the SDK's beta namespace, `client.beta`.